# Worked example: why gross margin fell in EMEA

A stakeholder sends an analyst one line: "Why is gross margin down in EMEA this quarter?" The analyst hands it to Claude Cowork, which can write the SQL, run it on the warehouse, explain the cause in plain English and draft a chart spec for the dashboard.

Before prompting, the analyst collects three files in a working folder named `Analytics / EMEA-margin-question`. The schema export is `finance-schema.sql` (dbt models would serve the same purpose), the metrics library is `metrics-library.md`, and the data dictionary is `data-dictionary.xlsx`. With Cowork pointed at this folder, the query is built on the company's own tables and metric names.

The prompt reads:

```
Here's the question from the business: "Why is gross margin down in EMEA this quarter?" Write the SQL to answer it, run it against the warehouse, and tell me what's driving the move. Then give me the chart spec to add to the dashboard so nobody has to ask again.
```

Three choices in that wording do the work. The stakeholder's sentence appears word for word, which keeps the answer aimed at what was asked and phrased in the asker's terms. The phrase "what's driving the move" requests the breakdown behind the figure: which segment, which change, which date. The closing request for a chart spec yields something reusable that the stakeholder can refresh alone next time.

When the task is done, the analyst finds the SQL, the result table and the answer memo in the same folder that held the three input files.